Does every click and keystroke need a picture in reply? The author of a ferry-timetable helper running `claude-sonnet-5` assumed so, and captures the page even after typing a port name.

With the browser use tool on the Claude API, an `image` block is mandatory for just two member tools (the individual actions in `browser_toolset_20260801`): `screenshot` and `zoom`. The tab-management members, `new_tab`, `list_tabs`, `switch_tab`, and `close_tab`, each answer with exactly one `browser_state` block. All remaining members return a `text` block, containing either what the member produced or a short acknowledgment such as `Clicked element ref_2.`

For the ferry helper, a click on the search button can be answered with one line of text. An image remains allowed on such results as an optional extra, though never on a tab-management result.